**How a new sign-in with Claude affects earlier tokens**

A new sign-in can end the tokens from a person's earlier sign-in. For signing in with Claude, a beta service on Claude Platform, this applies if both sign-ins have `offline_access` and only sign-in scopes (`openid`, `email`, `profile`, `offline_access`). The earlier refresh token stops working at the code exchange, the step where the app trades the new authorization code for tokens. The earlier access token stops within a few minutes. Tokens on another device are included.